Ivo runs a small game studio and wants an admin panel that shows the most recently created memory stores at the top. He also needs to know what to display when a date filter finds nothing.

Both answers come from the response shape of the Claude API's beta List Memory Stores endpoint, `GET /v1/memory_stores`, called with `anthropic-beta: agent-memory-2026-07-22`. The stores on a page arrive in the `data` field, an array of `BetaManagedAgentsMemoryStore` objects, where each object represents one memory store. They are ordered newest first, so Ivo can render them in the order received without writing his own sort.

When no stores match the filters, such as `created_at[gte]` or `created_at[lte]`, `data` is an empty array. His panel can check for that and show a "no stores found" message.